**Agent, environment and memory store are each in their own file. Which piece actually connects them?**

A deployment does. In an `ant apply` project (CLI 1.30.0 or later), a file in `deployments/` names the other Claude API resources by relative path:

```markdown
---
name: Nightly review
agent: ../agents/reviewer.md
environment_id: ../environments/cloud.yaml
resources:
  - path: ../memory_stores/review-notes.yaml
    access: read_write
schedule:
  type: cron
  expression: "0 3 * * *"
  timezone: America/Los_Angeles
---

Review any open pull requests. Start with the oldest.
```

`agent` and `environment_id` each take a path directly. The memory store goes in a `resources` entry, where `path` sits beside `access: read_write`. A `schedule` of `type: cron` takes an `expression` and a `timezone`. The prose under the frontmatter becomes the message that starts each session.